# How to receive Zoom chatbot webhooks on a development machine

The `build-zoom-team-chat-app` skill belongs to the partner-built Zoom plugin in Anthropic's knowledge-work-plugins GitHub repository. It gives Claude reference material for Zoom Team Chat integrations, including a path for local chatbot development. A chatbot receives events from Zoom, such as slash commands and button clicks, as webhook requests sent to its Bot Endpoint URL.

**Step 1: Pick the starting code.** The skill recommends beginning with the Chatbot Quickstart, Zoom's official tutorial, at github.com/zoom/chatbot-nodejs-quickstart.

**Step 2: Expose the local server.** For local development the skill uses ngrok, installed through npm and pointed at port 4000:

```bash
npm install -g ngrok
ngrok http 4000
```

**Step 3: Register the address.** Copy the HTTPS URL that ngrok provides, add a path such as `/webhook`, and enter it as the Bot Endpoint URL in the Zoom Marketplace. The skill's example address is `https://abc123.ngrok.io/webhook`.

**Step 4: Check the signature on each request.** The skill supplies this function:

```javascript
function verifyWebhook(req) {
  const message = `v0:${req.headers['x-zm-request-timestamp']}:${JSON.stringify(req.body)}`;
  const hash = crypto.createHmac('sha256', process.env.ZOOM_VERIFICATION_TOKEN)
    .update(message)
    .digest('hex');
  return req.headers['x-zm-signature'] === `v0=${hash}`;
}
```

The signed string has three parts joined by colons: the prefix `v0`, the `x-zm-request-timestamp` header and the request body serialized with `JSON.stringify`. The function computes an HMAC-SHA256 of that string as a hex digest, keyed with the `ZOOM_VERIFICATION_TOKEN` environment variable. It returns true only when the `x-zm-signature` header equals `v0=` followed by the digest.